Last week Noor, a product manager, asked Claude in a local session: "next Monday at 9am, summarize the pull requests merged since Friday." It is now Wednesday, she wants to look at that job again, and it isn't in her list. She wonders whether it was erased.

What she created is a local one-time task in Claude Code Desktop, a scheduled task set for a single run at a future time. After such a task has run, it may not appear on the **Scheduled tasks** page, and a list option is there for this case.

Noor opens the **Code** tab and clicks **Scheduled** in the sidebar (**Routines** if her app shows the earlier name). She clicks the sort icon above the list and selects **Include completed**. She can then click the task to open its detail page.